**Code review: listing a Claude Managed Agents session's files with the TypeScript SDK**

A pull request adds a helper that collects the files from a Claude Managed Agents (beta) session through the Files API. The session ran in a cloud sandbox. The submitted version:

```ts
const shortId = session.id.replace("sesn_", "");
for await (const f of client.beta.files.list({ scope_id: shortId })) {
  const resp = await client.beta.files.download(f.id);
  console.log(await resp.text());
}
```

**Comment 1: keep the session ID intact.** `scope_id` is the correct filter name, but its value has to be the ID exactly as `sessions.create()` returned it, such as `sesn_011CZx...`. The API validates the prefix, so stripping it is a bug.

**Comment 2: the beta header is missing.** Filtering by `scope_id` needs `managed-agents-2026-04-01`. Calling through `client.beta.files` does not add that header for you, so it must be passed in `betas`.

**Comment 3: inputs are in this list too.** A session-scoped list includes the files mounted as session resources. Skip any entry where `downloadable` is false.

**Comment 4: check the dependency version.** `scope_id` is typed from `@anthropic-ai/sdk` 0.88.0 onward (the Python equivalent is `anthropic` 0.92.0). Please confirm that the project is on at least that release.

**Comment 5, not blocking.** The `beta` namespace is needed on the list call only as a way to send the header. The download could equally go through `client.files`, as could uploads.

Revised version:

```ts
for await (const f of client.beta.files.list({
  scope_id: session.id,
  betas: ["managed-agents-2026-04-01"],
})) {
  if (!f.downloadable) continue;
  const resp = await client.beta.files.download(f.id);
  console.log(f.filename, f.size_bytes, await resp.text());
}
```